# Code review: summarizing user events from the Claude Compliance API

This Python function turns activities returned by `GET /v1/compliance/activities` into log lines. Each `activity` is one parsed JSON object from the response's `data` array.

```python
def describe(activity):
    if activity.get("type") == "claude_user_role_updated":
        return f'{activity["user_email"]}: {activity["previous_role"]} -> {activity["current_role"]}'
    if activity.get("type") == "claude_user_settings_updated":
        return [u["current_value"].strip() for u in activity["updates"]]
```

**Comment 1: the role branch hides two cases.** `claude_user_role_updated` covers a role change, but also a user joining or leaving the organization. A null `previous_role` means the user was added, and a null `current_role` means the user was removed. Both fields are optional, so indexing them can raise `KeyError`. Indexing `user_email` is safe, since it and `user_id` are required.

**Comment 2: setting values are not all strings.** The `updates` array is required, and each entry names its setting in `type`. `full_name` and `display_name` hold strings, while `artifacts_enabled`, `latex_enabled`, `analysis_tool_enabled` and `chat_suggestions_enabled` hold booleans, which have no `.strip()`.

**Comment 3: values can be missing.** `previous_value` and `current_value` are optional and nullable. For `mcp_tools_enabled` they can be null or absent, and they are null every time the activity's `organization_id` is null.

Revised version:

```python
def describe(activity):
    kind = activity.get("type")
    if kind == "claude_user_role_updated":
        who = activity["user_email"]
        old, new = activity.get("previous_role"), activity.get("current_role")
        if new is None:
            return f"{who} removed"
        if old is None:
            return f"{who} added as {new}"
        return f"{who}: {old} -> {new}"
    if kind == "claude_user_settings_updated":
        return [
            (u.get("type"), u.get("previous_value"), u.get("current_value"))
            for u in activity["updates"]
        ]
```